Lena's interactive fiction game runs long sessions on the Claude API and relies on cached conversation history. She added logic that gives Claude a small reasoning allowance for casual dialogue and a larger one for puzzle scenes. After the release, her dashboard showed cache hits falling to zero.

The allowance is `budget_tokens`, the fixed thinking budget of extended thinking (thinking type `"enabled"`). Its value is part of the cached prompt. Each time her code changes the number between turns, the cached messages no longer match and they miss.

Lena should keep `budget_tokens` the same for the whole conversation. In practice, her game picks one budget when a session starts and sends that value on every turn, whether the scene is small talk or a puzzle.